# Reference: the three degrees of freedom in Agent Skill instructions

*Degrees of freedom* describes how tightly the instructions in an Agent Skill's `SKILL.md` file constrain Claude. The rule for authors is to fit the specificity to two properties of the task: how fragile it is and how much it varies.

| Level | Form of instruction | Suits tasks where |
|---|---|---|
| High | Text-based instructions | several approaches are valid, context drives decisions, heuristics guide the work |
| Medium | Pseudocode, or scripts with parameters | a preferred pattern exists, some variation is fine, configuration affects behavior |
| Low | Specific scripts with few or no parameters | operations are fragile and error-prone, consistency is critical, a set sequence must be followed |

**High.** A code review process can be four lines of text:

```markdown
1. Analyze the code structure and organization
2. Check for potential bugs or edge cases
3. Suggest improvements for readability and maintainability
4. Verify adherence to project conventions
```

The steps name goals and leave the method to Claude.

**Medium.** Report generation can be a Python template, introduced with "Use this template and customize as needed":

```python
def generate_report(data, format="markdown", include_charts=True):
    # Process data
    # Generate output in specified format
    # Optionally include visualizations
```

The function fixes the pattern, while `format` and `include_charts` carry the permitted variation.

**Low.** A database migration gets one command, preceded by "Run exactly this script":

```bash
python scripts/migrate.py --verify --backup
```

The Skill then adds that the command must not be modified and that no additional flags may be added.